`usage.output_tokens_details.thinking_tokens`, found on the result message in the TypeScript Agent SDK, is the final count of thinking tokens for the top-level agent loop. It is available when the model or provider reports a breakdown, and tokens used by subagents are not included in it. It differs from the numbers in `thinking_tokens` system messages (`SDKThinkingTokensMessage`), which are running estimates made for progress display.